One subsidiary of a holding company shows no cost codes at all in the group's Claude Code spend report, while its sister firms show plenty. The developer suspects the staff there simply ignore tagging.

An empty `tags` object (`{}`) on a Compliance API local session has several possible causes, and two of them apply to a whole Claude Enterprise organization. The organization may use a customer-managed encryption key, or it may not be eligible for tags. Other causes concern a single session: its latest retained Claude API call had no tags, or that call was made in a claude.ai project. These are examples, not an exhaustive list.

When every session sharing one `organization_uuid` comes back empty, check that organization's encryption key setup and tag eligibility before concluding that users skipped the step.